To get a vendor contract reviewed with Anthropic's Commercial Counsel plugin (commercial-legal, in the claude-for-legal repository), a user goes through the `/commercial-legal:review` command. When the document is detected as a vendor MSA, a services agreement or something similar, that command loads a reference skill holding the review instructions. The skill cannot be called on its own, because its frontmatter sets `user-invocable: false`. Its name is vendor-agreement-review.